A law student who chose the quick setup is not locked into it, and one who wants to change a single part of their answers need not sit through every question again. To do the entire interview later, the student runs `/law-student:cold-start-interview --full`; to re-do just one part, the command is `/law-student:cold-start-interview --redo <section>`. Both are forms of the cold-start-interview skill in the law-student plugin of anthropics/claude-for-legal.